**I'm drafting a proposal to amend MCP's governance. Now that the new release cycle process defines a seven-day majority vote, is that all I need to clear? And did it strip the Lead Maintainers of their role?**

The answer is no on both counts. SEP-3398 (Release Cycle Updates, accepted 2026-10-14) leaves the existing authority of Lead Maintainers in the Model Context Protocol project in effect.

It also doesn't lower the bar for governance changes. Where a proposal amends governance, the stricter rules in SEP-2085, on governance succession and amendment, apply. Those cover the requirements for the proposal itself, the comment period, and approval. Plan your draft around SEP-2085 and don't rely only on the ordinary SEP acceptance vote.